# Questions and answers: why policy-diff reports vary in shape

*These answers concern `policy-diff`, the skill in the regulatory-legal plugin of Anthropic's claude-for-legal repository that compares a regulation with a company's indexed policies.*

**What does the full report contain?**
Below a work-product header that varies with the user's role, it identifies the regulation, the effective date and the count of extracted requirements. The bottom line gives the number of gaps needing action, the date and the top 3. A summary table shows each requirement with the policy affected, a None/Partial/Full gap rating and the owner. Detailed diffs, new policies needed and no-gap requirements complete the body.

**Why did a final rule produce only one paragraph?**
When every requirement of a final rule or NPRM (notice of proposed rulemaking) shows no gap against the named policy, Claude is told to drop the per-requirement analysis. The paragraph explains that the policy already covers the matter, points to the policies that the regulation does touch, recommends rerunning `/regulatory-legal:policy-diff` against them, and sets a next review cycle or trigger. The skill regards a negative finding against the wrong target policy as a matter of routing rather than compliance analysis.

**Why was every requirement flagged "no policy match"?**
That is the default when the policy library index in `~/.claude/plugins/config/claude-for-legal/regulatory-legal/CLAUDE.md` is empty. The output then carries a note explaining that every requirement has been flagged as a new-policy gap. The note tells users who have relevant policies to add them by editing that file or with `/regulatory-legal:cold-start-interview --redo`, and then to run the diff again.